# Migration guide: retiring a hand-written refusal retry in a Python service

Many services wrap each Claude call in a loop that catches a refusal and tries another model. Client-side fallback, a beta middleware in the Claude SDKs for the Messages API, can replace that loop. Work through these steps in order.

**Step 1: look for server-side fallback first.** If the API can retry for your model and platform, use that, since it takes one request where the client-side approach takes two.

**Step 2: decide whether the loop should stay.** Keep your own retry, and use fallback credit in it, if the service calls the API over HTTP or if it depends on custom logic.

**Step 3: confirm that the middleware fits.** It suits SDK callers whose model or platform has no API-side retry, teams that want a single setting to cover everything a client sends, and applications that want to pick the fallback models and hold each conversation on whichever one answered.

**Step 4: move the model list to the client.** Delete the loop, pass the fallback models to `BetaRefusalFallbackMiddleware`, and call the beta Messages method.

```python
from anthropic import Anthropic, BetaRefusalFallbackMiddleware

client = Anthropic(
    middleware=[BetaRefusalFallbackMiddleware([{"model": "claude-opus-4-8"}])],
)

def ask(question):
    response = client.beta.messages.create(
        model="claude-opus-5-5",
        max_tokens=1024,
        messages=[{"role": "user", "content": question}],
    )
    print("Served by", response.model)
    return response
```

**Step 5: remove the credit handling.** Fallback credit is what prevents a cached conversation from being charged a second cache write on the retry, and the middleware redeems it automatically.

One conflict needs attention afterward: a request that sets `fallbacks` raises an error on this client, so send such requests from a client with no middleware.